**The new version of Claude projects (beta): one conversation, parallel threads**

The new version of Claude projects, currently in beta, makes a project a single conversation. The user says what they need as it comes to them, and Claude splits the work into parallel threads that run in the cloud. Claude tells the user which work is done and which items are waiting on them. Closing the laptop does not stop the threads; they keep going.